# Questions and answers about `invalid_request_error` on the Claude API

**Which HTTP status goes with this type?**
`invalid_request_error` arrives with status 400 and is not retryable, so the request has to be corrected.

**What does the response contain?**
The body holds a top-level `"type": "error"`, an `error` object with its own `type` and `message`, and a `request_id`. A call that omits `max_tokens` gets back something like this:

```json
{
  "type": "error",
  "error": {
    "type": "invalid_request_error",
    "message": "max_tokens: Field required"
  },
  "request_id": "req_011CSHoEeqs5C35K2UUqR7Fy"
}
```

**Which mistakes in the request body lead here?**
Four are typical: JSON that is malformed, a required parameter that was left out (`model`, `max_tokens` or `messages`), a value of the wrong type such as a string in place of an integer, and a `messages` array with nothing in it.

**Can a header cause it when the body is fine?**
Yes. The `anthropic-beta` header produces a 400 when its value is not accepted, with this message:

```
Unexpected value(s) `<value>` for the `anthropic-beta` header.
```

**Does that message prove that the beta value is misspelled?**
No. A value that does not exist and a real value that is not enabled for the caller's organization get identical wording. Both explanations stay open until one of them is ruled out some other way.

**What should a client confirm before sending?**
Three structural checks prevent the common cases: `model` is a valid model ID, `max_tokens` is a positive integer, and `messages` has at least one entry.